**A repeated 404 in an agent with async tools**

An error that returns straight after a replay often suggests a conversation the Claude API can't store, but async tools offer another explanation. On message threads (beta), a tool result that reports a call as still running, or a later result for that call, can trigger `thread_not_found` even on a freshly created thread. A create request takes any result an unthreaded request would take, so send those results there with the whole conversation. The block to look for is a `tool_result` with `status: "running"`.